**Built-in browser data deletion**

The built-in browser in Claude Desktop on third-party (3P) can save a Code session's open tabs and the addresses that a user visited. The app deletes both after an admin turns off the built-in browser. Signing out can delete more. When a user signs out of Claude Desktop and the app can't tell from the sign-in who the user is, for example with AWS SSO or an API key, it deletes the saved tabs and addresses, and also the sign-ins and cookies from the **Browser** pane.